**Keeping the gateway's task count across a `setup.sh` re-run**

Running `setup.sh` again on a deployed Claude apps gateway service can shrink it to a single task. The script, which provisions the ECS Fargate track in the `examples/gateway/aws` example bundle, puts the count back to 1 unless it is told the current number. An operator who has scaled the service up should note how many tasks it has and supply that figure ahead of the re-run. The variable that carries the figure is `DESIRED_COUNT`.